Claude's memory tool qualifies for zero data retention, abbreviated ZDR, on Claude Platform. The eligibility is conditional: restrictions apply to Covered Models. This limit is separate from availability, since the tool can be used with all models through the Messages API while its ZDR status carries the Covered Models caveat. The memory tool is the client-side feature with which Claude creates, reads, updates and deletes files in a memory directory across conversations.